One page is the limit for a data pack's executive summary, and the workbook should move logically from that summary into detail, with every required tab in order and nothing missing. On appearance, borders are kept to a minimum and serve only structure, sub-items are indented by 2 spaces, accounting underlines are single and double, and column widths are appropriate. These requirements come from the structure and presentation checks of datapack-builder, a skill in the investment-banking plugin within Anthropic's financial-services GitHub repository.